Opus 4.7, Opus 4.8 and Fable 5 changed how they treat effort settings in Claude Code 2.1.280. Each model has a launch-default effort, which it had been holding over certain explicit choices. The release stopped that for three kinds of choice: `/effort` used in `-p` (headless mode) or the Agent SDK, an `effortLevel` from project, managed or `--settings` configuration, and a per-model level.